`claudeMd`, a managed-only Claude Code setting for organization-managed memory, holds a single string containing the text of a CLAUDE.md file. Write it as you would write the file, Markdown included, and represent each line break as `\n`. This `managed-settings.json` deploys a heading and two rules as a Markdown list:

```json
{
  "claudeMd": "# Engineering rules\n\n- Always run make lint before committing.\n- Never push directly to main."
}
```